**Troubleshooting hillclimb report display (state schema v2)**

These entries cover surprises in `report.html`, the page rendered from a hillclimb `state.json`.

**Rows cluster under the wrong heading.** Check the order of `tags` on each `Example` (one row of the eval set). The first entry, `tags[0]`, is the primary grouping key, and the rest serve only as secondary filters. If your adapter was written for schema v1, move the old `category` value to the front of `tags`.

**An image appears as a download chip.** Look at the file size. When an attachment's `ref` is a path, which is resolved relative to the flow root, only files under 2 MB get inlined as `data:` at build time. Bigger files are offered for download. A `ref` can also be a `data:` URI or a URL.

**A slide deck has no preview.** That is expected. The `file` kind covers docx, pptx and anything else, and like `url` it shows a download/open chip. In-page display belongs to other kinds: `image` and `svg` render inline, `html` loads in a sandboxed scrollable iframe, `pdf` uses the browser's native viewer in a scrollable embed, and `json`, `text` and `code` appear in a `<pre>`.

**An attachment takes up too much room.** Use its Hide/Show toggle, which every kind has.

**A rep has no scores.** Inspect its `RepResult` for a `status` field. That field is written only for reps that were not 'ok', such as 'truncated' ones, and those reps carry an empty `scores` object, `{}`.